**Q: I ran `/skill-doctor` in Claude Code and `/debug` and `/code-review` aren't in the report. Bug?**

That's expected. Those two are bundled skills, the ones that ship with Claude Code, and the `/skill-doctor` report leaves out both bundled skills and enterprise skills. Every other skill in your session is covered. For those, the report flags any skill in the skill listing (the list of available skills shown to Claude) that has never been invoked, and it tells you where to turn that skill off. It goes beyond individual skills too: plugins you haven't used recently are listed as well. The command itself requires Claude Code v2.1.252 or later.